A researcher adds repeat runs to her model comparison and plans to change the random seed each time, without knowing what else the seed controls. The sweep guide of the eval-audit-and-sweep skill ("Picking the Right Model" workshop) says a parameter sweep is only meaningful if every cell, or model-and-setting combination, sees the same tasks under the same conditions. It usually pins a seed or an explicit task-ID list so that each cell runs identical examples, and it fixes any simulated-user or judge model across all cells. When adding trials, it varies the seed only after reading the harness source code to confirm that the seed perturbs sampling randomness alone and does not change which tasks are selected. If task selection does depend on the seed, the seed stays fixed and the harness's own `--num-trials` supplies the repeats.